"I'm not hunting down three passwords for something that might not even work," says a developer at a used-bookstore chain. She wants an agent that turns trade-in notes into catalog entries, and earlier tools demanded logins on their first screen.

Onboarding for Claude Managed Agents, Anthropic's hosted agent product, puts those requests last. Its philosophy is "value before credentials": the user goes from an idea to a runnable session, one run of the agent, before any authentication is asked for. Both entry points share this approach, the Console quickstart and the guided interview:

```
/claude-api managed-agents-onboard
```

She describes the job, then settles the agent and its environment first. Credentials are not skipped. Any that the design implies are flagged as they become relevant, then collected once at session setup, where they bind in `sessions.create()`.